**Where to tell Claude for Desktop about an MCP server**

Connecting a Model Context Protocol (MCP) server to Claude for Desktop means editing one JSON configuration file, and creating it first when it is missing. With VS Code installed, these commands open it on Linux, macOS and Windows (PowerShell), in that order. On all three platforms the file is named `claude_desktop_config.json`.

```bash
code ~/.config/Claude/claude_desktop_config.json
```

```bash
code ~/Library/Application\ Support/Claude/claude_desktop_config.json
```

```powershell
code $env:AppData\Claude\claude_desktop_config.json
```